`sessionStatusLine`, the Claude Desktop on 3P key (since 4.4212.0) that runs a local program to fill a status line, is marked consent-required. A value delivered by a bootstrap server, one of the places the app can receive configuration from, applies only after the user approves it. The exception is when machine-scoped device management set that server's address. The `trustBootstrapDelivery` key overrides this default. No approval is needed for a value set in an MDM profile, the local configuration file or the Enterprise Admin Console.